**`anthropic.messages.create` as the parent of API tool spans**

`anthropic.messages.create`, the OpenTelemetry span for a Claude Messages API request, is the parent of the tool span for a tool that the API runs during that request. An exception covers tool uses from code that another tool runs: their parent is that tool's span, which on the Messages API belongs to the code execution tool. An API tool span's children are steps within the tool use, for example a `web_search` tool span or the MCP client spans for an MCP tool's call.